Before an AI agent is approved and running in production at a financial institution, Anthropic's template calls for an information security review, a model risk assessment under SR 11-7, business continuity planning and a controlled production release; these make up the Production Readiness phase. Earlier, the institution sets up Bedrock in a production VPC with security controls following FFIEC guidelines, obtains and tests Claude model access, and deploys MCP servers for 1-2 data sources, which is the Technical Foundation phase. Both phases belong to the timeline template in Anthropic's financial services guide to building autonomous AI agents.